Anyone wanting to see how results are tested in Anthropic's claude-cookbooks Retrieval Augmented Generation (RAG) evaluation has two Python files to read. Promptfoo, the tool that runs the evaluation, comes with a wide array of built-in tests, and the cookbook also keeps test logic of its own. For the end-to-end system that logic is found in `eval_end_to_end.py`, and for the retrieval system it is found in `eval_retrieval.py`.